**My theory: reasoning I can't read isn't really in the prompt, so blank blocks and thinking-off requests carry no thinking cost. Right?**

Both halves are mistaken. On the Claude API, a thinking block that the model keeps counts at the length of the full thinking, even when its `thinking` text is empty. A blank-looking block sent back to a model that keeps earlier turns, such as Claude Opus 5.5, uses the context window and is billed as input at that full length.

Turning thinking off doesn't clear the history either. Blocks from earlier turns can still stay in the context and be billed as input. Use token counting to measure a conversation before sending it, and thinking block clearing to change what is kept.